The messages endpoint for local sessions, `GET /v1/compliance/apps/sessions/local/{session_id}/messages`, is part of the Claude Compliance API for Claude Enterprise organizations. It rebuilds a transcript from the Claude API calls captured while a session ran on a user's machine. The transcript contains user prompts, assistant text, tool calls and the text portions of tool results, exactly as sent except for size truncation. URLs, credentials and personal data in that content are not masked, so treat every transcript as sensitive.